**Q: Say someone who isn't an admin gets as far as our setup endpoint, or the issuer Claude sends already belongs to a different customer. How should our server turn down the express admin setup call?**

Leave the workspace exactly as it was and respond with a `4xx` status that carries `error` and `error_description`. Claude shows these to the administrator running express admin setup for Enterprise Managed Auth, the auto-connect feature for MCP connectors on Claude Team and Enterprise plans, so write a description that names the problem.

Your two cases each have an error value:

- `access_denied`: the user doesn't administer the workspace, meaning the customer's tenant in your product.
- `issuer_in_use`: another customer's workspace has registered the issuer.

A refusal must change nothing, so the workspace's current trusted issuers stay in place.